**Design note: a quarterly reporting assistant on Claude Opus 5**

*Goal.* The assistant reads charts and documents, builds a workbook, and drafts a slide deck. We selected Claude Opus 5, which is built for enterprise work alongside complex agentic coding and has particular strength on long-horizon agentic tasks. Our Claude Opus 4.8 prompts are the starting point, because Claude Opus 5 handles such prompts well out of the box.

*Reading visual input.* Understanding charts, documents and diagrams is a strength of Claude Opus 5, as is replicating UI and frontend visuals. Our prompts still contain workarounds that were tuned to help earlier models with images. Each one gets re-validated, since some might now be unnecessary.

*Tools for vision.* The model will have tools for analyzing an image, cropping it and visually checking its own work over repeated steps. Claude Opus 5 gives its strongest vision performance in that setup, and providing tools is a more cost-effective lever than relying on thinking alone.

*Office outputs.* Claude Opus 5 can create and work with complex spreadsheets that span multiple sheets and contain non-trivial formulas, and the slide decks it produces are well structured. Our house style and deck template go into the prompt, which is where any specific style or template requirement belongs.

*Input size.* The context window on Claude Opus 5 is 1M tokens by default, and that is also its upper limit. Instruction following, tool calling and reasoning stay consistent throughout the window, which suits a job that reads many reports in a single run.